`platform-efs-attestation-2026-11-05` is the beta that a platform passes when creating an end customer's user profile for Enterprise Frontier Safeguards (EFS, in beta) on Claude Models on Google Cloud (Google managed). In the Python SDK it goes in `betas`, next to an `efs_edc_20261119` attestation of type `list` that names Anthropic's eligibility list. The single call creates the profile and marks it eligible. `workspace_id` holds the default workspace's ID.

```python
client = anthropic.Anthropic()

profile = client.beta.user_profiles.create(
    name="Example Co",
    policy_attestations={
        "efs_edc_20261119": {
            "type": "list",
            "eligibility_list_id": "elst_011CZkZEw1jJdr7oATSiWoB2",
        },
    },
    workspace_id=workspace_id,
    betas=["platform-efs-attestation-2026-11-05"],
)
```